After a cleanup renamed `get_event` to `find_event`, every request from a concert ticketing assistant began failing with an error. The old name was still in the list of tools whose links Claude may open.

That list is a `url_sources` filter on the Claude API's web fetch tool. It holds `tool_reference` objects, and each name must match a tool in the request's `tools` array: a client tool for `client_tool_results`, a server tool for `server_tool_results`. Any mismatch fails the request.

```json
{
  "tools": [
    {
      "type": "web_fetch_20260318",
      "name": "web_fetch",
      "url_sources": {
        "client_tool_results": {
          "type": "only",
          "tools": [{ "type": "tool_reference", "name": "find_event" }]
        }
      }
    },
    {
      "name": "find_event",
      "description": "Look up a concert and return its page link",
      "input_schema": {
        "type": "object",
        "properties": { "artist": { "type": "string" } },
        "required": ["artist"]
      }
    }
  ]
}
```

The filter type also matters as the app grows. Under `"only"`, a tool added to `tools` later does not count as a URL source; under `"except"`, it does. `url_sources` works with `web_fetch_20250910`, `web_fetch_20260209`, `web_fetch_20260309` and `web_fetch_20260318`.